**Q: How can I ask users for camera and mic access before they join the Zoom meeting I've embedded?**

Call `navigator.mediaDevices.getUserMedia` first. The Web SDK Embedding guide in the partner-built Zoom plugin for Claude, in Anthropic's knowledge-work-plugins repository, requests both permissions before joining with this function:

```javascript
async function requestMediaPermissions() {
  try {
    await navigator.mediaDevices.getUserMedia({ 
      video: true, 
      audio: true 
    });
    return true;
  } catch (err) {
    console.error('Permission denied:', err);
    return false;
  }
}
```

Passing `video: true` and `audio: true` asks for the camera and the microphone together. Because the call is wrapped in a try/catch, the function returns true on success. When permission is denied, it logs the error and returns false.